**Meeting briefings from the Wealthbox plugin for Claude**

Before sitting down with a client or prospect, an advisor who uses Wealthbox CRM can get a concise, decision-ready briefing for that upcoming meeting. Its content comes from synthesizing the complete client relationship across connected systems. Of the five skills in the Wealthbox plugin for Claude, the one that creates this briefing is `prepare-client-meeting`.